**How much instrumentation work should I budget? We want a span for every model call and tool call in our Managed Agents sessions, and I'm dreading wrapping all of it by hand.**

You don't need to wrap those calls. Once OpenTelemetry is set up for your organization, the Claude API can emit the spans itself: one for each model request and one for each tool use that the API runs. This covers Messages API requests as well as Managed Agents sessions. A span is OpenTelemetry's record of a single operation within a trace, and you view the spans in your own observability platform, with your application code left as it is. The setup consists of adding a destination that points the API at your platform's OTLP endpoint.